A systems administrator's agent needs to connect to a remote machine with `ssh` from an OpenShell sandbox, and a rule built from REST methods and paths does not fit that traffic. NVIDIA's OpenShell Policy Advisor guide (v0.1.2) covers clients that can use the explicit proxy but whose wire protocol is opaque to L7 (application-layer) inspection, naming `ssh`, `nc` and `git-remote-http`. For these, the agent's policy proposal should omit `protocol` and retain default TLS handling.

Two settings are off limits to the agent. The guide says never to propose `protocol: tcp` or `tls: skip`, because those choices bypass application-authority inspection and require an administrator to add the rule explicitly. If the connection needed either setting, the administrator would have to add that rule, and the agent would not request it in a proposal.